**Q: How should I word a request to Claude for variance commentary? I don't want blanks filled with guesses.**

Cover three things: audience and format, sources to use and cite, and handling of gaps. Sent in a Claude project that holds your export and template, it might read:

```
Draft the March variance commentary for cost center 410. Our controller
reviews it. Make it a doc I can share with the controller to edit.

Use the budget-vs-actuals export, in our commentary template's order.
Explain every variance over 10% or $10,000, citing the export row for
each figure.

Mark anything the data doesn't explain, or the budget owner must still
confirm, "To confirm" instead of filling it in. List assumptions at the end.
```

Adjust the month, cost center, and threshold to yours.